**Worked example: planning a .NET client for the Zoom Video SDK on Windows**

A developer is building a WinForms app on the Zoom Video SDK for Windows and uses the video-sdk/windows skill from the partner-built Zoom plugin (anthropics/knowledge-work-plugins) as a guide.

*Learning the SDK's shape.* She begins with the SDK Architecture Pattern, which the skill designates its master document. Every feature follows three steps there: obtain a singleton (SDK, helpers, session, users), implement a delegate for event callbacks, and then subscribe and use.

*Building the wrapper.* Because the SDK is a C++ library and her app is .NET, she turns to the skill's C++/CLI wrapper guide, a set of 8 patterns meant for wrapping any native C++ library for .NET. Pattern 1 gives the basic wrapper structure, covering project setup and class layout. Pattern 3 uses gcroot to carry callbacks from native code to managed events; `gcroot<T^>` keeps the garbage collector from collecting managed references held in native code. Pattern 4 handles cleanup with a destructor plus finalizer, `~Class()` and `!Class()`, for IDisposable.

*Checking framework specifics.* For WinForms, the skill lists gcroot, Finalizer and LockBits as the C++/CLI patterns to study, with IDisposable and thread safety as production concerns. Had she chosen WPF, the list would have turned to `Freeze()` and Dispatcher for converting a Bitmap into a BitmapSource.

*Debugging silence.* In testing, her delegate's callbacks never fire. The skill calls this the most common issue and attributes 99% of "callbacks not firing" cases to a missing Windows message loop, so she opens `troubleshooting/windows-message-loop.md` first.